**Q: I've been moved onto a team that owns an internal system I've never seen. I assume the codebase-context skill in the Glean plugin for Claude only reads source code, so I'd have to dig up the docs myself?**

That assumption is mistaken. The `codebase-context` skill draws on both code and documentation from across the organization to gather architectural context about an internal system. It is meant for requests to understand a system's architecture, to find the system's repos (its code repositories), or to get an overview. Someone new to a system can use this skill of the Glean plugin for Claude to learn how the system is structured and where its code lives.